**Elapsed-time clock: why 14% and 7% both appear**

The elapsed-time clock, which shows a model the seconds used so far, has two time results for the single Claude Opus 5.5 agent on Anthropic's 70-problem physics set, where it was paired with a "time matters" sentence. Average time fell 14%; the typical problem, the median of per-problem ratios, fell 7%. The average overstates the benefit, because all of its saving came from one problem where the agent without the changes ran code for about half an hour per attempt.